Every morning Keiko opens her laptop with nine roles to fill and no clear idea of which one needs her first. Some applicants are waiting on a decision, some have gone silent, and a few interviewers began their feedback and never finished it.

The `daily-brief` skill in the Greenhouse plugin for Claude builds a recruiter's morning brief from Greenhouse applications and scorecards, and shows it as a page. The brief covers decisions waiting and scorecards started but not submitted. It flags quiet candidates as well as new ones. It also gives a status word per req, meaning one word for each job requisition, so Keiko can scan all nine roles and choose where to start. The plugin's reads respect her Greenhouse permissions.